`tunnel_id` is the single path parameter of Rotate Tunnel Token, the endpoint in the Claude API's Tunnels API that rotates a tunnel's connector token. It is a string holding the ID of the tunnel, in the form `tnl_...`, and it fills the placeholder in `POST /v1/tunnels/{tunnel_id}/rotate_token`. The Tunnels API is in research preview, requires the `anthropic-beta: mcp-tunnels-2026-06-22` header, and may change without a deprecation period.